A firm ceiling on searches per turn takes more than a sentence in the system prompt. The system prompt steers a model such as Claude Sonnet 5.6 toward more searching or toward direct answers, but it is not the enforcement mechanism. To enforce a limit in the Messages API, set `max_uses` on the web search tool. Claude Managed Agents offers web search without that option.

```json
{"type": "web_search_20250305", "name": "web_search", "max_uses": 3}
```